The standard inference path of the Claude Messages API is the route taken by a system instruction appended partway through `messages`. The feature concerns the shape of the request, and once the response has been returned, nothing is stored on the server. These appended `role: "system"` entries, known as mid-conversation system messages, are eligible for zero data retention (ZDR). That eligibility carries one caveat, which is that restrictions apply to Covered Models.